While reading the test results for her release-notes plugin, a technical writer named Hana spots what looks like a contradiction. One check says it failed, yet the run above it has a perfect score. She suspects a scoring bug.

Claude Code's `claude plugin eval` is working as designed here. By default each case runs in two arms: with the plugin loaded, and without it as the no-plugin baseline. Each case has graders, which are pass/fail checks on what Claude produced. In a two-arm run, a grader that shows `passed: false` under a run that scored 1.0 is one that is excluded from the score on purpose.

Hana can confirm this by looking at the grader's `scored` field. It is `false` for the excluded grader, which explains why the failed check did not pull the run below 1.0.